**If I mistype a slash command in Claude Code and hit Enter, does it run whatever it thinks I meant?**

It used to run the closest fuzzy match, but Claude Code 2.1.236 stopped that. Pressing Enter on a slash-command typo now reports the problem and runs nothing in its place. The same holds for a command that isn't available in the current session: Claude Code tells you so instead of substituting a similar one. Two shortcuts survive the change. Prefixes of a command still run, and so do aliases.